**Limiting Slack access before launch**

An Owner setting up Claude in Slack may want only certain people to use it from the moment it goes live. Claude Tag addressed this in the release notes for Claude Code 2.1.359 (January 5, 2027). During the launch step of setup for Slack, the Owner can restrict usage through the option titled "Who can tag Claude".